**Q: When my lead scores all come out flat, which HubSpot fields set the order, and in what sequence?**

The lead-triage skill in Anthropic's Small Business plugin treats scores as flat when the top and bottom composites differ by less than 10 points. It then orders leads by this six-step ladder in place of the composite:

1. `hs_lead_status`: `NEW` before `IN_PROGRESS` before empty.
2. `hs_is_unworked` = `true`, meaning nobody has touched the lead yet.
3. `hs_buying_role`: contains `DECISION_MAKER`, then `CHAMPION`, then the rest.
4. `jobtitle`: seniority words (VP, Director, Head, Chief, Owner, Manager).
5. `num_associated_deals` ≥ 1, meaning pipeline is already attached.
6. `createdate`: newest first.